The sprint planning view in the Canopy build plan is a split view, with the backlog on the left, the sprint on the right and a resizable divider between them; smaller screens may use a tabbed view instead. A dropdown selects which sprint to plan, next to a "Create Sprint" button. Sprint details consist of name, dates and goal, and the sprint can be edited inline. The plan describes Canopy, a JIRA-like app, and is kept in Anthropic's archived repository anthropics/riv2025-long-horizon-coding-agent-demo.